The quickdesign skill's MCP tool table labels five Spy Brands tools as "(Phase 2)", each at a cost of 0. Spy Brands is QuickDesign's competitor ad library. `quickdesign_spy_get_brand` returns a single brand by id, `quickdesign_spy_get_brand_ads` lists a brand's ads, `quickdesign_spy_best_ads` gives top performing ads across the library, `quickdesign_spy_trending_ads` gives the trending feed, and `quickdesign_spy_add_brand` registers a new brand on demand.